To run one browser or desktop agent on several clouds without changing models, pick from Claude Haiku 5.5, Sonnet 5, Sonnet 5.5, Opus 4.8, Opus 5, or Opus 5.5. Only these six are listed everywhere: the Claude API, Amazon Bedrock, Claude Platform on AWS, both forms of Claude Models on Google Cloud, and Microsoft Foundry hosted on Anthropic or on Azure. Any other model needs a check against the target platform, because coverage varies for the beta browser and computer use SDK toolsets in Python and TypeScript.